A release engineer supports internal tooling that he has tested against only a certain span of Claude Code versions. Tickets keep coming from people on much older or newer builds, and he answers each with "check your version."

Claude Code managed settings have two version controls, and they act at different moments. `minimumVersion` is a version floor for updates: it prevents auto-update from installing anything below an organization-wide minimum. `requiredMinimumVersion` and `requiredMaximumVersion` define a required range that is applied at launch: Claude Code refuses to start when the running version falls outside the approved range.

His problem concerns what people are running, at both ends of the span, so he sets `requiredMinimumVersion` and `requiredMaximumVersion`. A team that cares only about what auto-update installs would choose `minimumVersion`.